Some companies go directly to having an admin accept the terms, with no need to ask for access beforehand. This holds for Enterprise Frontier Safeguards (EFS) on two platforms, Claude Models on Google Cloud (Anthropic managed) and Claude Platform on AWS. Later setup still waits on the Anthropic account team's confirmation that the organization can offer EFS. The businesses that can skip the request are the ones that count as an approved company.